Farmers using a crop-planning app complain that its assistant goes silent for minutes whenever it runs a yield simulation. The app's backend uses Claude Platform on AWS, and the developer needs a model that can keep talking during the wait.

He can use async tools in Claude Managed Agents, which are in beta on that platform and let the agent respond to messages while its tool calls run. Claude Platform on AWS supports the feature on 11 models: Claude Fable 5.2, Claude Fable 5.1, Claude Fable 5, Claude Opus 5.6, Claude Opus 5.5, Claude Opus 5, Claude Opus 4.8, Claude Sonnet 5.6, Claude Sonnet 5.5, Claude Sonnet 5, and Claude Haiku 5.5. No Claude Mythos model is on that list.

With a listed model chosen, he sets `async_tools` to `{"type": "enabled"}` when creating each session. His client must answer every tool call that waits on it when the event arrives.